Yesterday Lena, an in-house counsel, ran `/review-contract` from her customized Legal plugin in Claude and told it to add a step she found missing. Claude updated the skill. Today the step is gone, and she's about to start a sticky note of reminders.

Lena missed the second save. After running a skill and spotting something to adjust, such as a step to add or a format to match more closely, she can tell Claude in the same session:

```
add this to the plugin so it's right next time
```

Claude updates the skill, and she then has to save the plugin again to keep the change.

Later edits need no separate procedure. Editing a saved plugin works the same way as customizing it: open a session with the plugin and tell Claude what to change.